`fold`, the verdict for a subagent whose work moves into the main agent, went to both returns and account in the single loop plan for the support-desk example of anthropics/single-agent-loop-kit (as-tool run, audited 2026-10-09). The plan describes returns as "A four-step procedure over three API calls with nothing that needs its own context." It describes account as "Two sentences of prompt over three API calls." Confidence was high in both cases.